**Does Claude request async handling in its `tool_use` block?**

*I expected a flag in the call telling me to reply later, but the block looks ordinary.*

Your reply makes the call async. In the Messages API async tools example, `claude-opus-5-6` sends a normal call:

```json
{ "type": "tool_use", "id": "toolu_01", "name": "run_tests", "input": { "package": "api" } }
```

The application starts the four-minute job and answers right away in a `user` message:

```json
{ "role": "user", "content": [
  { "type": "tool_result", "tool_use_id": "toolu_01", "content": "Started job 12. The tests are still running.", "status": "running" }
] }
```

Because of `status: "running"`, the call stays open, and the outcome follows later in another `tool_result` block for `toolu_01`. The wait tool has to be declared in `tools`. Claude Opus 4.8 and newer models support async tools, which need no beta header of their own.